# Case study: one morning of messages to a release assistant

A release manager chats with an assistant that runs on `claude-sonnet-5-6` through the Messages API. The application uses the MCP connector (beta), which attaches remote Model Context Protocol (MCP) servers to a request. One request can connect to several servers, so this application attaches three every time: Jira, Notion and an in-house reporting server with a tool that returns charts.

**9:05, "search Jira for open bugs."** This is the explicit case. The message names the service and maps to a tool's described capability, so `claude-sonnet-5-6` calls the Jira tool.

**9:12, "what's blocking the release?"** Jira goes unmentioned, yet the question still maps to what the Jira server's tools describe. An implicit request like this can trigger a call just as the explicit one did.

**9:30, "how do Notion databases work?"** No tool is called. This asks for general knowledge about a connected service, and the model answers it directly even though Notion is attached.

**9:33, "what's in my Projects database?"** The subject is similar, but this message asks about the manager's own content, and it triggers the Notion tool.

**9:50, a request for the reporting server's chart.** The connector can get images from MCP tools, such as charts and screenshots, so an image-returning tool is usable here.

After reviewing the log, the developer wants more lookups on borderline questions. The place to adjust that is the system prompt, which steers how readily the model calls MCP tools.